**Q: Which below-level shortcuts does rule R2 flag as failures in `k12-lesson-differentiation` for social studies?**

R2, the standard scope preservation rule in the social studies reference of Anthropic's `k12-lesson-differentiation` skill, lists three common failure modes:

1. Swapping a corroboration task, where students compare two sources, for a single-source task. The rule describes this as "not differentiation, just a different assignment."
2. Taking the essential question out of below-level work.
3. Asking below-level students for identification where the lesson calls for argumentation.

All three conflict with R2's requirement that every level address the original standard with each of its elements still in play.